**Q: I've been paying for our Claude API usage on my personal card and now have a company one. Do I need to write to support to swap them?**

You can handle it in the Claude Console. Payment methods for a Claude API account are managed on the Billing page, whose address is `platform.claude.com/spending/billing`. Standard accounts accept major credit cards, so a company card from a major issuer network fits. The same Billing page is where you buy API credits, with a $5 USD minimum per purchase. If your company is an enterprise customer, it can also arrange invoicing or other payment methods rather than relying on a card.